**Q: Our MDM profile sets `isLocalDevMcpEnabled` to `false`, so users still can't add their own local MCP servers after we move Claude Desktop to the Enterprise Admin Console. Correct?**

Not correct. On a device that uses the console's configuration, the managed profile's `isLocalDevMcpEnabled` value of `false` doesn't block local MCP servers that users add. It affects only local (stdio) servers in the console's managed MCP servers, which start only if the profile's own `managedMcpServers` lists a local (stdio) server of the same name.

To keep blocking the servers that users add, turn off **Allow local MCP servers** on the console's **Connectors** page.